**Q: I thought the Ruby MCP tutorial client does one round of tool calls and then prints an answer. Is that right?**

No, it loops. The Ruby client from the Model Context Protocol (MCP) "Build an MCP client" tutorial repeats a three-part cycle: Claude chooses tools, the client executes them through the MCP server, and the results go back to Claude.

Two conditions end the cycle. The first is that Claude answers without making a tool call. The second is that the client reaches `MAX_TOOL_TURNS`, the constant that limits how many tool-use turns one query may take. After the loop ends, the natural language response is displayed to you. A single query can therefore involve several rounds of tool use before anything final appears.